Kofi, a regional sales director, is preparing next year's territory plan and needs to dig through two years of sales figures first. His company lets Claude pick the model automatically, and he worries he'll be given a lightweight one for work this important.

Auto, the Claude Enterprise model router that Anthropic launched in beta on December 14, 2026, chooses a model from the kind of work in a chat's first message. At launch it assigned Claude Opus 5.5 to multi-step or high-stakes work, with data analysis and strategy and planning as the examples. Kofi's opening request to analyze the figures or build the plan is the type of task meant for Opus 5.5, while simpler jobs went to Haiku 5.5 or Sonnet 5.5. Anthropic said the way Auto matches models to tasks may change over time, so this describes the launch behavior.